`stop_details.fallback_credit_token` holds the token that a Claude API refusal provides for a retry on a fallback model, under the fallback credit beta. It has a value only when all six conditions hold:

* The model supports fallback credit.
* The request read tokens from the cache or produced output another model can continue.
* Any extra conditions for the refusal category are met.
* The request isn't part of a batch.
* The refusal doesn't follow a tool call that failed to match your schema.
* The request doesn't turn on `resumption`.

Otherwise, this field and `fallback_has_prefill_claim` are `null`.